A finance systems administrator notices that her accountants download signed agreements from Ironclad, miss the occasional amendment, and then look up each customer in NetSuite to see what revenue was already recorded.

Connectors let Claude work directly with those systems. For contract to ledger extraction in Claude Cowork, where Claude pulls ASC 606 fields from executed contracts, the user adds one connector for each tool that Claude should use and keeps control of permissions and access. The Ironclad connector reads executed contracts straight from the CLM, the contract system, including amendments and order forms. The NetSuite connector populates the revenue recognition (rev-rec) schedule and checks what has already been booked for the customer. Adding both with their Connect buttons gives Claude the contract terms from Ironclad and the booking history from NetSuite.